**Decision guide: should this Claude chat get a public link?**

A public link gives anyone who has it a view of a snapshot of your Claude chat. Work through these questions before creating one.

**Which plan are you on?** Public links exist on Free, Pro, Max, and Ultra. On Team or Enterprise you cannot create one; chats you share there are visible only to signed-in members of your own organization.

**Must only certain people see it?** Then a public link does not fit, because it cannot be restricted to named recipients. Sending it privately to one colleague will not, by itself, put the chat in search results, but that colleague is free to forward the link or post it.

**Does the reader need your attachments?** Files you attached to the chat are left out of the snapshot. If the discussion is about a spreadsheet you uploaded, the link will not deliver that spreadsheet.

**Can you accept copies you don't control?** Any viewer can copy the text, take a screenshot, or repost it. Third-party archive and scraping services may keep their own version too. Shared chat pages carry a "noindex" instruction asking search engines not to list them, but it does not apply to those outside copies.

**Would you post this on the open web?** This question decides it. If the answer is no, the content should not go behind a public link.